Investment memo creation is a common use case of Claude for Financial Services. The product creates comprehensive investment materials that contain data-driven insights and have professional formatting. One limit applies to memos as it does to every other use: Claude for Financial Services is built for research and analysis, not investment advice.